A travel-guide editor suspects that a team of agents saves money only by skimming fewer pages than one strong agent would read. The Claude Cookbook notebook on the orchestrator pattern for Claude Managed Agents (beta API) tested this. It ran a frontier orchestrator with cheap workers against a solo frontier agent held to the same verification standard. On the authors' runs, made before the notebook moved to the `multiagent_20261001` type, both arms did nearly the same amount of reading. Two things differed: the billing rate and the shape of the work. The team's twenty lookups ran as parallel worker threads at the cheap rate, while the solo agent worked through them serially in one frontier-priced context. For the editor's fact-checking, the pattern moves the reading to a cheaper rate rather than reducing it.